**Several of us are Owners of our Claude Enterprise organization. Can we go through the security center as a group and keep a record of what we decide about each setting?**

You can. In the security center, the Organization settings page that entered beta for Claude Enterprise on November 5, 2026, Owners and the Primary Owner can work through a review together using attestations. With attestations, the reviewers record the state of each control, that is, each security setting on the page, and accept risks. Both the recorded states and the accepted risks are handled in one place, on the same page that compares the organization's settings with Anthropic's configuration best practices.